**What to have ready before sending text to Claude through AWS**

Getting a reply from Claude on Amazon Bedrock means settling three questions: how your program reaches the service, which model should run, and what text that model should receive. Each question has its own component. Reaching the service is the job of the Bedrock Runtime client, choosing the model is the job of the model ID, and carrying the input text is the job of the user message. All three are essential for a first request.